Daniel's booking server keeps each visitor's draft itinerary in a map tied to their ongoing session. He hopes to adopt the newer Model Context Protocol (MCP) version now and leave that map alone until next quarter.

SEP-2567 (created 2026-03-11, status Final) rules out that combination. The SDKs' existing stateless mode, in which the server generates no session ID, becomes the only option for servers that speak the protocol version SEP-2567 introduces. The rollout is a clean break with no deprecation window.

Daniel's server therefore stays on the older protocol version until he has migrated. The migration replaces the session-scoped map with a map keyed by an explicit handle (an ID the server mints), adds a `create_*` tool, and adds the handle as a parameter to stateful tools. Meanwhile, a client that supports both versions speaks the old protocol to his server.